Retainer and deposit transactions get a specific warning in the QuickBooks reference of the month-end-prep skill, part of Anthropic's small-business plugin. The reference states that a customer deposit is not revenue until the work is delivered. It adds that this distinction matters less if the user is on cash-basis accounting. Even then, the skill tells Claude to flag any large Deposit-type transaction that has no matching Invoice, for the user's awareness.